A check in a tabletop-miniatures shop's deploy script was supposed to stop when its field lookup went wrong. A typo slipped in, the script passed anyway, and its log filled with complete agent records:

```bash
ant beta:agents list --transform modle --format jsonl
```

This is how the `ant` CLI treats lists. The `--transform` flag runs its GJSON path (an expression that selects parts of JSON) against each item of a list or a stream. When the path finds nothing in an item, `ant` prints that item in full and carries on without failing. The exit status gives no sign of the miss, so the script has to examine the printed lines if it cares. Correcting `modle` to `model` fixes this case. A path that misses on a response body, such as a single resource, does fail the command.